**What it takes to modify an environment or vault from a login**

Creating, changing or destroying an environment, vault, vault credential, deployment or agent for Claude Managed Agents depends on who signed in, since a login used by the Anthropic Terraform provider on the Claude API acts with that person's own role. Reads succeed for lower roles like billing or user, while the API turns down their changes. The threshold is a developer role or higher, in the organization or in the login's workspace, and Workspace Limited Developer counts at the workspace level.